Grace teaches a programming course on an aging laptop that is slow under load and often goes to sleep. Starting background tasks in Claude Code sometimes failed on it, and she wanted to know why.

Background sessions, which she manages in agent view (`claude agents`, research preview), depend on a background service, and Claude Code v2.1.246 hardened that service's startup in three ways. When the service process dies after printing an error, Claude Code began reporting the failure and quoting the service's first error line. When the machine sleeps during startup, it began retrying the start once instead of failing. For a newly started service that is alive but slow to accept connections, the wait grew from 45 seconds to about two minutes.

On v2.1.246 or later, Grace lets a slow start run and reads the quoted line if the process dies.